# Decision guide: steer the live memory store or steer a dream?

The "Agents that remember" workshop (Code with Claude 2026) presents two optional steering texts for memory in Claude Managed Agents. They belong to different objects and act on different work.

**To change how the agent uses its store in a session, edit `prompt`.** A memory store is persistent, filesystem-like storage that an agent reads and writes across sessions, and it is attached to a session through a resource object of this shape:

```json
{"type":"memory_store","memory_store_id":"<id>","prompt":"...","access":"read_write"}
```

The `type` is `memory_store`, `memory_store_id` identifies the store, and both `prompt` and `access` may be left out. Text placed in `prompt` is injected into the system prompt, where it guides when the agent reads, what it writes and how it organizes the store. The workshop calls this field "the lever you'll iterate on" and proposes an experiment: alter it, rerun the sessions, and check whether the file structure changes.

**To consolidate history that already exists, run a dream and set `instructions`.** Dreaming is a batch job. It takes an existing memory store and transcripts of past sessions, runs a model over them, and writes the distilled memories to a new memory store. According to the workshop, this converts raw conversation history into structured recall and lets the agent improve from its own transcripts. What a dream reads is given by its `inputs`, such as a store plus historical and recent sessions. The `instructions` prompt determines how the extracted material is organized.

**Where the results go.** The `prompt` field affects the store that is attached to the session. A dream runs asynchronously and delivers its result as a new memory store.